**A short glossary of Claude API prompt-cache debugging**

Prompt caching on the Claude API matches the exact bytes of a request's prefix up to each `cache_control` breakpoint. These terms come up when that matching seems to fail.

**Overlap.** The part of a growing conversation that two consecutive requests share. The earlier request's prompt must reappear in it unchanged, byte for byte, as a prefix of the later one. The newly appended turn at the end is the only legitimate difference.

**Moving marker.** A `cache_control` breakpoint that advances to the newest turn on each request. It appears in every diff of adjacent payloads, yet it causes no miss, because blocks marked earlier are still cache hits.

**Tier.** One of three cache levels: tools, system and messages, in that order. A change invalidates its own tier and the ones below it, so many parameter changes leave part of the cache usable.

**Server-tool write.** A 5-minute cache write that server tools such as web search insert automatically after their results, when the request already uses caching. It lands at a position the developer did not mark and is expected behavior, not an invalidator.

**TTL breakdown.** The object `usage.cache_creation`, which splits `cache_creation_input_tokens` (tokens written to cache) by lifetime into `ephemeral_5m_input_tokens` and `ephemeral_1h_input_tokens`.

**Null diagnostics.** The response value `diagnostics: null` from cache diagnostics, the opt-in server-side comparison of consecutive requests on platforms that have it. It reports that nothing diverged before the last breakpoint. It does not report that the cache hit.

**Null miss reason.** The value `{"cache_miss_reason": null}` from the same feature. Here the comparison wasn't ready, and the next turn is the one to check.